A tool on Fatima's new weather-data server fails now and then, and she wants a record of what happens inside it. Her draft sends diagnostic messages to the connected AI application over the same protocol that carries the requests.

The Model Context Protocol (MCP) has a server feature for that, protocol logging, but it is deprecated as of protocol version `2026-07-28`. New implementations should use one of two alternatives. A stdio server, meaning one that talks to a local process on the same machine through standard input and output streams, should log to `stderr`. The other option is OpenTelemetry.

Fatima's server currently runs over stdio, so she removes the protocol logging code from her draft and writes her diagnostics to `stderr`. The `stderr` advice is specific to stdio servers, so for the remote version she plans over Streamable HTTP, she chooses OpenTelemetry.